# Five Misconceptions About Claude Model Deprecation

**"Deprecated means it stopped working."** Anthropic uses four lifecycle terms, and only Retired means that. An Active model is fully supported and recommended. A Legacy model no longer receives updates and might be deprecated later. A Deprecated model still functions but is no longer recommended, and Anthropic supplies a recommended replacement and assigns a retirement date. A Retired model is unavailable, and requests to it fail.

**"Then a deprecated model is as good as before until its last day."** Anthropic warns that deprecated models are likely to be less reliable than active ones. Workloads belong on active models if they need the highest level of support and reliability.

**"A model has one retirement date everywhere."** Amazon Bedrock (both `bedrock-mantle` and `bedrock-runtime`) and Claude Models on Google Cloud (Google managed) are partner-operated and set their own schedules, so status and dates there can differ from the Claude API. For example, Claude Sonnet 4.5 was retired on Anthropic-operated platforms on November 30, 2026, yet is available as a deprecated model on `bedrock-runtime`.

**"Everyone gets an email first."** Publicly released models get at least 60 days' notice, and the announcement appears on Anthropic's model deprecations page. Emails reach customers with active deployments of the model on the Claude API. Cloud platform users, even on an Anthropic-operated platform, should check which dates apply to them rather than count on an email.

**"Retirement erases the model."** Anthropic retires models to ensure capacity for new releases and has committed to preserving model weights long term. It hopes to offer past models publicly again at some point, and it acknowledges the downsides: required migration, lost access for researchers, and risks related to safety and model welfare.